# How to check a Sales command-center page from Claude for Manufacturing

The Sales page is one of four command-center pages in the Claude for Manufacturing plugin. Chain 1 feeds it at quote release. These steps test it against the rules in the plugin's shared file `command-center.md`.

1. **Confirm the content.** The page should show commercial performance for the period, with the intake record and the quote attached to the run.

2. **Read "attached" as a reference.** An attachment on a command-center page is an identifier plus enough of the record to be useful, so that a reader can locate the full version. The plugin uploads nothing.

3. **Check the audience.** Sensitive values follow the audience rule in `secret-config.md`. A Sales page shown to a customer has no margin line, while the internal one may have it.

4. **Look at any section without data.** Under the rule in `absent-is-not-zero.md`, it must say that it has no data. The plugin's illustration comes from quality work: "no open corrective actions in this window," an empty heading and "we could not read the quality library" are three different things.

5. **Check the styling.** Pages render per `artifact-style.md`. The exception is a controlled document, which keeps the plant's own template.

6. **Place the page yourself.** Sales, like Supply Chain, is always an offered page: an artifact produced in the conversation for you to open, read, and save or forward. It is written as a replacement for the last one, with the same sections in the same order, so putting it where the previous version lived makes the change visible at a glance. The plugin does not put it there.